**$X, the measured price of one pass**

$X is the cost of running a Claude-powered app's eval set once at one rep, and it is the base unit of an eval hill-climb budget. It is built from recorded data, never from a guess. The `usage` fields of every case in a recent results file are added together, and if no results file exists yet, a small sample run supplies them. When a model does the grading, the judge calls are part of the total. Per-token prices then turn the sum into dollars.